**Q: Writing a smoke test for our Okta federation setup. What should I assert on in the response from Anthropic's token exchange?**

A: Two fields show that a Workload Identity Federation exchange succeeded. The `access_token` starts with `sk-ant-oat01-`, and `expires_in` holds a value in seconds.

Be careful about which response the test inspects. Okta's own JSON response also has a field called `access_token`, but that one contains the Okta JWT your workload submits as its identity token. The `sk-ant-oat01-` prefix belongs to the short-lived token that Anthropic returns in exchange. A failed exchange can instead come back as a `401` `authentication_error` with the message `Authentication failed`, and the deny reason is then listed on the authentication history page in the Claude Console.